Players of a text-adventure game trade many messages with a narrator built on the Claude API in Ruby. When one player reports a strange reply, the developer matches timestamps by hand to work out which traced calls belong to that playthrough, because a single client serves everyone.

The Anthropic Ruby SDK's OpenTelemetry tracing accepts a conversation ID on each request. It is passed through `request_options`, inside an `open_telemetry:` hash, under the key `conversation_id:`. Since it is set per request, the shared client can send a different ID for each playthrough.

```ruby
message = client.messages.create(
  model: "claude-opus-5-6",
  max_tokens: 1024,
  messages: [{role: "user", content: "Hello, Claude"}],
  request_options: {open_telemetry: {conversation_id: "conv_42"}}
)
```

Here a call to `claude-opus-5-6` carries the ID `conv_42`; the game passes its own identifier for the playthrough in that position.